**Q: Which API parameter takes my callback URL so Claude Managed Agents can tell me when a session changes state?**

The place to register it is the Console. Claude Managed Agents (beta) delivers session state changes by webhook, which removes the need to poll, and the endpoint that receives them is Console-registered.

Your handler then has two jobs. First, verify every delivery with HMAC before trusting it. Second, fetch the details yourself: the payload is thin, so treat it as a notice that something changed and follow up with an API call to get the information you need. A handler written on the assumption that the whole session arrives in the request body will be missing data.